Lena, who runs a market-research boutique, pictures a team of five agents with a manager handing out work. She asks whether to start there.

Anthropic's launch-your-agent skill says no by default. One job with one context gets a single agent, and that is always the starting point on Claude Managed Agents.

The `multiagent` setup, a coordinator plus a roster of subagents, is reserved for three situations: genuinely separable specializations with different tools, credentials or models per role; fan-out over many independent items; or an escalation tier. Its limits are depth 1, at most 20 roster agents and at most 25 threads.

If Lena's work does qualify, for example through many independent company profiles, the order is fixed. The single most valuable subagent is built first, and the coordinator comes only after at least one subagent works alone.